**`"drop_block"` for thinking-block binding (Claude API, Claude Sonnet 5.5)**

`"drop_block"` is a value of `thinking.block_binding.prefix_mismatch_behavior`, set with the `thinking-binding-controls-2026-08-01` beta header. It lets a request with an edited earlier turn succeed. The API discards the stale thinking block, meaning one whose system prompt, tools or preceding messages have changed since it was created, and records the removal in the response's `input_transformations`. The cost is that Claude Sonnet 5.5 carries on without the reasoning that block held.

```python
thinking = {
    "type": "adaptive",
    "display": "summarized",
    "block_binding": {"prefix_mismatch_behavior": "drop_block"},
}
```